Why does turn twenty of a conversation now consume so much more input than the visible messages suggest? The developer of a personal-budgeting chat sees this pattern after migrating from Claude Opus 4.1 to Claude Opus 5.6. Her cost model adds up only what the user and the assistant said.

The missing term is earlier thinking. Thinking blocks hold the model's reasoning, and Claude Opus 4.1 strips the ones from earlier turns. Claude Opus 5.6 keeps them: they stay in context and count as input tokens. Because thinking is always on in Claude Opus 5.6, a long chat can accumulate such blocks over many turns.

She should revise the cost model and any context-size estimate so that both include thinking blocks from previous turns, not just the visible messages.